# Decision guide: choosing how to share a Claude chat

The right way to share a Claude chat depends on the audience and on your plan.

**A few named people should read it.** Invite them by email. This is Claude's default sharing method, and only the people you choose can see the chat.

**Anyone with the link should be able to read it.** Email invitations don't do this; a public link does. Public links aren't available on Team and Enterprise plans.

**Your whole company should be able to read it (Team or Enterprise).** In the share dialog, set General access to "Anyone at [your organization]." Any signed-in member holding the link can then view the chat. This choice depends on an admin setting called Share chats with everyone in your organization, which starts out on. If an admin has turned it off, you are limited to specific people and groups, and chats you had already shared with everyone open only for the people and groups they were shared with until the setting returns.

**Someone outside your company should read it (Team or Enterprise).** Sharing on these plans stays inside the organization by default. You can invite an outsider only after an admin turns on Share chats externally. A coworker who hasn't yet become a member of your Claude organization is treated as an outsider and needs the same setting.

**The other person should keep working in the chat.** Inviting them won't accomplish that. Shared chats are view only, so a recipient can't reply, continue the conversation, copy it to their own account or download its files, and edit access can't be given.